Picture an application whose Anthropic Python SDK client already has a custom transport, and a teammate then adds a proxy address to the same HTTP client. From that point, requests go through the proxy and no longer use the transport. The two settings aren't combined. This is the precedence rule of `DefaultHttpxClient`, the class you pass as `http_client` to customize networking: when it receives both `proxy` and `transport`, `proxy` wins.